`release_notes` is an optional form field on Create Plugin Version, the Claude Plugins API endpoint for Claude Enterprise organizations. It holds up to 5,000 characters, is stored with the version, and is shown in the version history in claude.ai. The response returns `release_notes` as supplied, or null when the upload included none.

```bash
-F 'release_notes=Adds a review checklist for database migrations.'
```